The pair `include_default=true` and `external_key_id` locates every Claude Platform workspace that uses a given customer-managed encryption key (CMEK). List your workspaces with `include_default=true`, then keep those whose `external_key_id` equals the key's ID. The lookup is needed because `external_key.failed` and `external_key.recovered`, from organization webhooks (beta, Claude API), name no workspace: more than one can be on the same key. Anthropic's failure email names workspaces that were recently refused, but it might leave some out.